**I heard Anthropic's life sciences AI playbook includes results from FutureHouse and the Garvan Institute. Is that correct?**

That's correct, and they are two of four organizations whose results appear in it. The playbook is titled The Enterprise AI Transformation Guide for Life Sciences, and Anthropic offers it through the Life sciences AI adoption index page on claude.com. Alongside FutureHouse and Garvan Institute, it draws on results from Bluenote and Biomni. Anthropic describes the guide as a step-by-step playbook with three subjects: AI governance, pilot selection, and scaling AI in regulated science.